Interleaved thinking on Claude Platform means that Claude reasons about a tool result before making its next call or answering. Its data handling status covers two items. The feature is eligible for zero data retention, although restrictions apply to Covered Models, and it is also eligible for HIPAA. The endpoint named as applicable for both statuses is `/v1/messages`.